Attaching a memory store to a Managed Agents deployment can come with an explanation of what the agent should do with it, for example which notes to read or what to record. That guidance applies to the individual attachment, reaches the agent through the memory section of its system prompt, and is limited to 4096 characters. In the beta Claude API it is supplied as the optional `instructions` string on the `memory_store` entry in the `resources` array of `POST /v1/deployments`.

```json
{
  "type": "memory_store",
  "memory_store_id": "memstore_example2",
  "access": "read_only",
  "instructions": "Use this store as the style reference for reports."
}
```